**Q: I was under the impression that the Lusha Talent Sourcing plugin for Claude is only a connection to Lusha, with no skills bundled in. Is that right?**

No, the plugin includes three skills in addition to its connector to `mcp-hr.lusha.com`. In its Claude marketplace listing, each skill is a named task with a description of what it does and when to use it. The three are `keep-a-list-live`, `leadership-change-sourcing` and `source-movable-talent`. The first reports what changed on a saved candidate list and works the list. The second finds people whose position changed because a senior leader above them left or was replaced. The third sources talent for an open position. All three appear under "What's included" on the Lusha Talent Sourcing page on claude.com.